Before connecting a new tool to Claude, Nuria, the operations lead at an agency, has a practical question. If one connection reaches every client brand, how far does the access extend, and are the brands kept apart?

Abency, a Claude marketplace plugin for marketing agencies, answers both parts in one sentence of its listing: "Cada token está limitado a tu organización, con aislamiento estricto entre marcas." In English, each token is limited to the user's organization, with strict isolation between brands. A token here is the credential that grants access. Two boundaries are therefore claimed. The first surrounds the organization, which for Nuria means her agency, and the second separates the brands from one another. Both are Abency's own claims, made in the same description that says all brands can be managed in natural language through a single connection.